Renaming an API key and changing an API key's status are both done with the same Claude API call. A rename goes in the request body as `name`, and a status change goes in as `status`. Because both parameters are optional, a request can carry only the one that matters, as in the rename below. The call that accepts these two fields is Update API Key, sent as `POST /v1/organizations/api_keys/{api_key_id}`.

```json
{"name": "Developer Key"}
```